Salesflare is a customer relationship management (CRM) product aimed at small and medium-sized business-to-business (B2B) companies. Its listing in the Claude marketplace calls it "a simple yet powerful CRM" and names five things it helps teams do: track leads automatically, follow up consistently, manage visual sales pipelines, collaborate on customer relationships, and reduce manual CRM admin.